A high school science department chair, Devon, worried that his colleagues would sit through his AI training session without taking part. He had started drafting his own worksheet with an opening question, a few exercises and a closing pledge.

He can set that draft aside, because the AI Fluency for pK-12 Train the Trainer kit on Claude Academy includes a learner workbook that turns the workshop into something participants do. It has four parts: a warm-up reflection, the core 4D activities, a delegation matrix, and a commitment to close. The 4D activities take their name from the 4D Framework, which trainers using the kit lead their colleagues through. With the workbook, Devon's colleagues begin by reflecting, work through the activities and the matrix, and finish by making a commitment.